Blocking a tool call in Claude Code before it executes is the job of a hook on `PreToolUse`. Reacting to the outcome takes one of two other events, chosen by result: a call that succeeded triggers `PostToolUse`, while a call that failed triggers `PostToolUseFailure`. Hooks are user-defined handlers that Claude Code runs automatically at these points. One exception applies: neither `PreToolUse` nor `PostToolUse` fires for `EndConversation` calls.